# How to publish an MCP server from GitHub Actions with DNS authentication

This procedure automates publishing an npm-based local MCP server to the MCP Registry, authenticating with a domain name and a private key. The MCP Registry is in preview, so breaking changes or data resets may occur before general availability.

**1. Create the workflow.** Add `.github/workflows/publish-mcp.yml` to the server project. The DNS version starts when a tag matching `v*` is pushed, asks for `contents: read` as its only permission, and fixes the release of the `mcp-publisher` command-line tool.

```yaml
on:
  push:
    tags: ["v*"]

jobs:
  publish:
    runs-on: ubuntu-latest
    permissions:
      contents: read
    env:
      MCP_PUBLISHER_VERSION: v1.8.1
```

**2. Order the steps.** The npm package goes out first. After that the job installs cosign, downloads `mcp-publisher`, and checks the archive against its Sigstore bundle with `cosign verify-blob` before extracting it. Login and publishing come last.

**3. Put in your own domain.** The value `example.com` below is a placeholder and has to be replaced.

```yaml
      - name: Authenticate to MCP Registry
        run: ./mcp-publisher login dns --domain example.com --private-key ${{ secrets.MCP_PRIVATE_KEY }}

      - name: Publish server to MCP Registry
        run: ./mcp-publisher publish
```

**4. Add two secrets.** `MCP_PRIVATE_KEY` holds your Ed25519 private key and is the credential for DNS authentication. `NPM_TOKEN` holds your npm token and serves the package registry; the `npm publish` step receives it in the `NODE_AUTH_TOKEN` environment variable.

The registry secret changes with the login method. A workflow that uses a GitHub Personal Access Token needs `MCP_GITHUB_TOKEN` instead of `MCP_PRIVATE_KEY`, and one that uses GitHub OIDC needs no dedicated secret.